**Q: I'm porting an agent from TypeScript to Python with the Claude Agent SDK. Do I need to learn a whole new set of option names?**

No. The feature options match one to one, and only the casing changes. TypeScript's `Options` object uses camelCase, and Python's `ClaudeAgentOptions` uses snake_case, so `permissionMode` becomes `permission_mode`, `mcpServers` becomes `mcp_servers`, and `forkSession` becomes `fork_session`. Single-word options have no casing to convert: `agents`, `hooks`, `skills`, `plugins`, `resume`, `effort` and `sandbox` are spelled identically in both languages.

```typescript
const options = { allowedTools: ["Read", "Glob", "Grep"] };
```

```python
options = ClaudeAgentOptions(allowed_tools=["Read", "Glob", "Grep"])
```

Watch for one option outside that pattern: TypeScript's `additionalDirectories`, which lets tools reach files outside the working directory, is named `add_dirs` in Python.